**Publishing a private artifact with no approval prompt**

A new artifact visible only to its user could be published with no approval step starting October 6, 2026. The prompt remained for any artifact that requests connectors or other access. This change, part of Claude Code 2.1.292, applied to routines, covering runs that start on a schedule as well as runs started through Run now.